**Q: In the GitHub MCP events example, is the webhook my client registers the same one that GitHub calls? I'm confused about who is POSTing to whom.**

They are two separate, unrelated webhook hops. In the GitHub example of SEP-3415 (MCP Events extension, created 2026-10-05), the first hop runs from GitHub to the MCP server. It uses GitHub's native repository webhooks, is configured on the server side, and lies outside the extension. The second hop runs from the MCP server to the forward proxy, the endpoint that receives events for your client. Only this second hop is the MCP webhook, the one your client SDK sets up by calling `events/subscribe` with a URL and a `whsec_` secret. GitHub POSTs to the server, and the server POSTs to the proxy.